**Troubleshooting Claude Code: refusals and notices around versions 2.1.284 and 2.1.285**

**Symptom: publishing an artifact is refused for a file on a shared drive.**
Claude Code 2.1.284 (September 28, 2026) changed artifact publishing to reject files on a network share, meaning a `\\host\share` path or a `/net` automount. The exception was a file on a mapped network drive that had been added with `--add-dir`.

**Symptom: `/recap` answers with a short notice and does not run.**
Look at how the command reached the session. Version 2.1.284 made `/recap` decline when it was relayed from a chat thread, even the user's own thread, or when it came from a routine or webhook. It ran as before when typed in the terminal, the Claude apps, Remote Control, `-p` or an SDK host, so send it from one of those.

**Symptom: resuming a background session is refused.**
Run `claude --version`. Version 2.1.285 (September 29, 2026) improved `/resume` and `claude --resume` so that they opened a session running in the background instead of refusing. In that release a prompt supplied on the command line was delivered as the session's next turn:

```
claude --resume <id> "prompt"
```

**Symptom: Code Review seems to have ignored the repository's REVIEW.md.**
Read the Code Review check run. Version 2.1.285 improved it to say when REVIEW.md was not applied. A very large pull request and a REVIEW.md that is a symbolic link were the two examples given, so check for both.